**Q: Can answering an RFP really hurt our patent chances even if nobody bought anything?**

According to the `/ip-legal:invention-intake` skill in Anthropic's claude-for-legal ip-legal plugin, yes. The skill explains that the on-sale bar catches offers for sale of a product embodying the invention, not just completed sales, and that an RFP response describing the invention can trigger it. On its public disclosure and bar-date screen, the skill has Claude ask about sales activity, including quotes, RFP responses and offers for sale. It marks an invention offered for sale in the US more than 12 months ago as 🔴 likely barred.